**Q: After upgrading self-hosted Claude Managed Agents from 0.16.0, our fast mode agent on Claude Opus 4.8 feels slower, and I can't save edits to it. No runtime errors. Ideas?**

The agent probably doesn't meet the requirements for fast mode. Upgrades from 0.16.0 or earlier affect agents that use fast mode with Claude Opus 4.8. They also affect agents using fast mode with any model on Amazon Bedrock, Microsoft Foundry, or a `bedrock-invoke` model gateway.

Until such agents are updated to satisfy the requirements, existing ones silently run at standard speed. You also can't save one, and you can't override a session's model with fast mode. Updating the agent to meet the fast mode requirements is the fix.